# Conditions attached to Claude Code environment variables

Setting a Claude Code environment variable does not guarantee a change in behavior. The result can hinge on the installed version, the model in use, or another variable. Four examples show what to check.

**Version.** `CLAUDE_CODE_CUSTOM_HEADERS_HELPER_TTL_MS` requires Claude Code v2.1.341 or later. It gives the interval, in milliseconds, after which the headers from `customHeadersHelper` are refreshed, and it defaults to five minutes (`300000`). A value of `60000` refreshes them after one minute.

**Another variable.** `CLAUDE_CODE_DIM_BEHIND_DIALOGS`, which needs v2.1.346 or later, governs the brightness of the conversation behind command dialogs such as `/model` in fullscreen rendering. With `0` the conversation keeps full brightness. With `1` it is dimmed, except that no dimming follows when `CLAUDE_CODE_ACCESSIBILITY` is `1`.

**Model, for thinking.** `CLAUDE_CODE_DISABLE_ADAPTIVE_THINKING=1` applies to Opus 4.6 and Sonnet 4.6, where it replaces adaptive reasoning with the fixed thinking budget controlled by `MAX_THINKING_TOKENS`. Opus 4.7 and later, Sonnet 5 and later, Haiku 5.5, and Fable models are unaffected, since they always reason adaptively. Someone who sets the variable and then switches from Opus 4.6 to Opus 4.7 is back on adaptive reasoning.

**Model, for context.** `CLAUDE_CODE_DISABLE_1M_CONTEXT=1` turns off support for the 1M context window, with two visible results. Claude Code drops the `[1m]` variants from the model picker, and it holds models that default to the 1M window to 200K. Enterprise environments with compliance requirements can find this useful.

```bash
export CLAUDE_CODE_CUSTOM_HEADERS_HELPER_TTL_MS="60000"
export CLAUDE_CODE_DISABLE_1M_CONTEXT="1"
claude
```